**Design note: sizing one question in an inventory agent built on Claude Opus 5.6**

*Context.* Warehouse staff ask the agent things like "Can we fill tomorrow's three orders?" The agent runs on `claude-opus-5-6` through the Claude API, with tools that look up stock levels. We use thinking, the feature that lets Claude reason through a problem before answering. How much of that reasoning we see is our choice as developers.

*Shape of the work.* One staff question produces several API requests:

```text
User:      Can we fill tomorrow's three orders?
Assistant: [thinking] [tool_use: check_stock]
User:      [tool_result]
Assistant: [thinking] [tool_use: check_stock]
User:      [tool_result]
Assistant: [text: final answer]
```

These three requests form one assistant turn. User messages that carry tool results continue the turn, and it ends only at Claude's full response. With adaptive thinking, Claude Opus 5.6 decides afresh on each request whether to think, so any of the thinking blocks may be absent.

*Rejected approach.* The first draft treated `max_tokens` as the ceiling for a question. That reading is wrong. The parameter is scoped to a single request, and the transcript above contains three of them, each with its own allowance. A question that needs ten stock lookups gets more requests, and no value of `max_tokens` bounds their total.

*Chosen approach.* We give each control one job. `max_tokens` stays as the limit on an individual request. For the question as a whole we use a task budget, which gives Claude a target for the turn. Our internal notes call it a target, so that nobody confuses it with the per-request limit.

*Constraint.* A turn runs with one `thinking` setting. If we want a different setting, we let the turn finish and apply it to the next question.